Shifting security left in Claude Code is the stated purpose of one plugin in the Claude plugin marketplace. According to its listing, the plugin does this in two ways: through SAST guardrails that work in real time, and through risk enrichment for supply chain packages, powered by Cortex AppSec. The plugin is listed under the name Cortex AppSec (Palo Alto Networks).